# True or false: CA fingerprints on Claude Enterprise MCP tunnels

Test yourself on four statements about the certificate authority (CA) behind an install of an MCP tunnel in Claude Enterprise. The fingerprint is the value that shows which CA under **Certificates** on the tunnel's page belongs to an install.

**1. "The deployment tool alone decides which fingerprint command to run."**
False. On release 3.0.0 or later, the certificate is the first thing to settle. If the install uses your own server certificate, you fingerprint the `ca.crt` of the CA that signed the deployed `tls.crt`, whatever the deployment is. Only installs without their own server certificate choose between the Helm command and the Docker Compose command.

**2. "After adding hosts to a Docker Compose install, any host is the right place to run the command."**
False. The command belongs on the first host, and it runs from the deployment directory there.

**3. "Failures caused by a revoked CA last until someone acts."**
True. Requests begin failing immediately on an install whose CA was revoked, and they continue to fail until an Owner (an Owner or Primary Owner) adds the CA again or you replace the CA. Those are the two ways out.

**4. "On a release before 3.0.0, you can revoke an old-looking certificate while you wait for the fingerprint."**
False. On those releases you request the CA fingerprint from your Anthropic account team, and every certificate stays unrevoked until you have it.